A developer is adding recipe suggestions to a meal-planning app whose backend is written in JavaScript. So far she has assembled raw HTTP requests to the Claude API by hand, and she wants a library that handles the calls for her.

The Anthropic TypeScript SDK fits this job. It is a library that gives convenient access to the Claude API, and despite its name it serves JavaScript code as well as TypeScript, so her existing backend can use it. She installs it from npm under the package name `@anthropic-ai/sdk`:

```bash
npm install @anthropic-ai/sdk
```

If the team later converts the backend to TypeScript, the compiler version matters. The SDK supports TypeScript 5.0 or later, so a project pinned to an earlier release falls outside the supported range.